Whether C++ CMake tools need to be installed for a Windows Zoom Meeting SDK project depends on the build system: they are optional and matter only for CMake projects. "Desktop development with C++" and the Windows 10/11 SDK, by contrast, are required selections in the Visual Studio Installer. This workload list is given in the Windows reference of the Meeting SDK skill, within the partner-built Zoom plugin in Anthropic's knowledge-work-plugins repository.